**Q: When Claude finishes merging a pair of subagents with the single-agent-loop-kit, what will it report to me, and who decides?**

You decide. Step 2 of Anthropic's single-agent-loop-kit ends with a check-in in the `SKILL.md` layout. Under Found, Claude gives the comparison table, every changed task with its cause from the trace, tasks whose route changed, anything skipped, and edits to the main agent's prompt. Under Recommend, it gives keep, fix, revert, or more reps when the result is unclear, with the reason, plus the next worklist item and its token estimate from the baseline (`estimate.py`, shown next to what this run used). Under Need comes one question: "Keep it and go on to <next item>? keep and go on / keep and stop / fix / revert". The item is then ticked in `PLAN.md` with the numbers and your decision.